**I've always assumed the credential URL has to be character-for-character identical to the server URL. Which differences really matter?**

Claude Managed Agents compares a vault credential's `mcp_server_url` with the MCP server's URL in normalized form, so the match is not byte-exact. Scheme and host are lowercased, and default ports and trailing slashes are stripped. For a server declared as `https://mcp.linear.app/mcp`, these forms still match:

- `https://MCP.Linear.app/mcp` (host casing)
- `https://mcp.linear.app:443/mcp` (explicit default port)
- `https://mcp.linear.app/mcp/` (trailing slash)

Three kinds of difference break the match: a different path, a different subdomain, or a non-default port such as `:8443`. When no credential matches, the connection to the server is attempted unauthenticated.